**Keeping credentials out of shared artifacts**

Shared artifacts should not carry secrets, so a credential found in legacy code appears in masked form such as `AKIA****`. Patch hunks that remove credentials are set apart by `harden` in their own gitignored patch. Raw values land nowhere but the quarantine file when `--show-secrets` is used. The Code Modernization plugin keeps its inventory of found credentials in a gitignored `SECRETS.local.md`, or under `~/.modernize/<name>/` when working outside git.